**Computer use, the built-in browser, and Claude in Chrome on Claude for Government**

Computer use is the capability in which Claude sees the screen and controls the mouse and keyboard. It isn't available in Claude Desktop on Claude for Government. The built-in browser and Claude in Chrome are unavailable there as well. One related ability remains: in Code, the desktop application's mode for software development, Claude can still preview an app from a local development server.